**Reading an HTTP 400 from a Claude API file download**

A 400 status from `GET /v1/files/{file_id}/content` does not necessarily mean the file is undownloadable. The Claude API's Download File method pairs that status with five specific codes, found at `error.details.error_code`. One is `file_not_downloadable`, for a file with `downloadable: false`. The remaining four are `organization_on_hold`, `cmek_key_network_blocked`, `cmek_key_disabled` and `claude_code_key_creator_not_member`.